Margins are thin at a secondhand clothing marketplace that uses Claude Opus 4.8 twice per listing. As the seller types, the model picks a category for the item, and any delay is noticeable. Afterward it writes a product description, and the token bill for those descriptions keeps climbing.

The two lower levels of the effort parameter, which trades capability for speed and cost, cover these jobs. On Claude Opus 4.8, `low` is reserved for short, scoped tasks and latency-sensitive workloads that are not intelligence-sensitive, which describes the category pick. For the descriptions, `medium` fits: it serves cost-sensitive use cases that need to reduce token usage and can accept a trade-off in intelligence. Neither level is meant for work where intelligence matters most, since `high` is the recommended minimum for most intelligence-sensitive use cases.